**Where tools are registered in a Workers MCP server**

Tool registration in a Cloudflare Workers MCP (Model Context Protocol) server happens inside an `async init()` method, through `this.server.registerTool()`. In the pattern shown by Anthropic's `build-mcp-server` skill, `this.server` is a property assigned `new McpServer(...)`. Two imports make this possible:

```typescript
import { McpServer } from "@modelcontextprotocol/sdk/server/mcp.js";
import { McpAgent } from "agents/mcp";
```

Both the property and the method belong to a class that extends Cloudflare's `McpAgent` wrapper. The example declares it as `export class MyMCP extends McpAgent`.